Captions for a pet-adoption site come from Claude Haiku 4.5, and months ago someone put custom values for `top_p` and `top_k` into the request. The shelter now wants each caption to stay recognizable as machine-written. The developer reasons that only `temperature` could interfere, and she never set that one.

Her reasoning misses two thirds of the rule. Anthropic's text watermark, which supported Claude models put on the text they generate, might be absent when a request sets `temperature` to a non-default value, and a non-default `top_p` or `top_k` carries the same risk. This holds on Claude Haiku 4.5, Claude Sonnet 4.5, Claude Sonnet 4.6, Claude Opus 4.5, Claude Opus 4.6, and Claude Opus 3 (model access on request). Any single one of the three sampling parameters is enough. To keep the watermark on the captions, she omits all three from the request.